Claude Slides can keep a deck on brand even if you don't yet have a design system, the setup in Claude that supplies your brand's fonts and colors. Attach a deck or a brand file and ask Claude to match its look. If you want every future deck to start on brand, set up a design system in Claude.